Existing JSON Schema validators, by default, pass over keywords they don't recognize. Tool authors and SDK developers also know the convention of extension properties starting with `x-` from ecosystems such as OpenAPI. SEP-2243, the Model Context Protocol proposal created 2026-02-04 for HTTP headers on Streamable HTTP, relies on both points. Its header-mapping annotation, `x-mcp-header`, can be added to a tool's schema while validation keeps working, since tooling unaware of it skips it. For current requirements, the MCP specification and its changelog override this finalized proposal.